Finding the rule that a family of results has in common, forecasting the next case ahead of building it, and choosing the place where that rule says success is possible: these are the aims given for a plugin by Lex from SigmaStudioz. The plugin appears in the Claude plugin marketplace on claude.com under the title "What If the Theorist Built This".